A calmer slice is a portion of an eval whose scores vary little between reps, the repeated runs of the same variant. It is one remedy when hill-climbing a Claude-powered app and the baseline's per-rep scores swing widely, because under such swings a win is indistinguishable from variance. Raising the rep count is the other remedy, and both are preferred to chasing noise. Low run-to-run variance at small rep counts is one component of signal per token, the criterion for picking among evals or slices.